Fourteen or more days without activity marks a deal as quiet, and so does a close date that has passed on a deal still open. Since a business owner will act on three such deals but ignore twenty, they are ordered by what is at stake: value comes first and length of silence second. These rules are applied in standing mode, the scheduled CRM sweep of the crm-autopilot skill in Anthropic's small-business plugin.